**Container setup: which variables does the C# client read?**

*Running a .NET worker in Docker. I'd like the code to contain no settings and have everything injected at runtime. What names should I set for the Anthropic C# SDK?*

Construct the client with no arguments and it configures itself from the environment:

```csharp
using Anthropic;

AnthropicClient client = new();
```

Three variables map to three client properties. `ANTHROPIC_API_KEY` supplies `ApiKey`, `ANTHROPIC_AUTH_TOKEN` supplies `AuthToken`, and `ANTHROPIC_BASE_URL` supplies `BaseUrl`. You don't have to set all three. `BaseUrl` has a default of `"https://api.anthropic.com"`, so a typical container needs only the variable for whichever credential it uses.